**We've standardized on Claude Opus 5.6 and want background tool calls. Where can we deploy, and where can't we?**

Claude Opus 5.6 supports async tools, the Messages API feature for leaving a slow tool call running while the conversation continues, on these platforms:

- Claude API
- Claude Models on Google Cloud (Anthropic managed)
- Claude Models on Google Cloud (Google managed)
- Microsoft Foundry (hosted on Anthropic)
- Claude Platform on AWS
- Amazon Bedrock (bedrock-runtime), through InvokeModel only, not Converse, and not in AWS GovCloud

Two platforms don't list it: Amazon Bedrock and Microsoft Foundry (hosted on Azure). On those, the Claude Opus models with async tools support are Claude Opus 5.5, Claude Opus 5 and Claude Opus 4.8.